The arrow convention in the business-pulse output template, part of Anthropic's Small Business plugin, marks the direction of a change in a Business Pulse report. ▲ means up, ▼ means down and ▬ means flat, with flat defined as a change of less than 1%. The template tells Claude always to show the delta, the size of the change, after the arrow. A space separates the two, so the correct form is `▲ USD 2k` and the form `▲USD 2k` is wrong.